External MCP (Model Context Protocol) clients can be given access to templates, send-to-story workflows and custom tools, according to a plugin listing in the Claude marketplace. The listing describes two actions for the user: connecting those three kinds of item, and making them accessible to the outside clients. It pairs this with building custom MCP servers securely, and the plugin it describes is Tines.